**Q: My protected MCP tool returns `isError: true` with "Please sign in" when there's no token. That's enough for Claude to start sign-in, right?**

No. A `200` with `isError: true` means your server is returning a tool error instead of failing the HTTP request, and Claude shows no auth prompt for it. On a lazy-auth MCP server, where sign-in is deferred until a protected tool is called, that call should get `401 Unauthorized` with a `WWW-Authenticate` header carrying `resource_metadata`. Test it without a token, substituting your own URL and protected tool name:

```bash
curl -si http://localhost:3000/mcp \
  -H 'Content-Type: application/json' \
  -H 'Accept: application/json, text/event-stream' \
  -d '{"jsonrpc":"2.0","id":2,"method":"tools/call","params":{"name":"get_my_orders","arguments":{}}}'
```

The status line should read `401 Unauthorized`.